**Q: To be thorough, I list "over 18" under inclusion and "18 or younger" under exclusion. That's good practice under the clinical-trial-protocol skill's template, isn't it?**

No, that is the exact case the template tells you to avoid. The NIH/FDA protocol template bundled with the clinical-trial-protocol skill in Anthropic's anthropics/healthcare repository says the same criterion should not be listed as both an inclusion and an exclusion criterion. Its example: "do not state age >18 years old as an inclusion criterion and age ≤18 years old as an exclusion criterion." Both lines express a single age limit, so it belongs in only one list, either Section 5.1 Inclusion Criteria or Section 5.2 Exclusion Criteria.